Enumerating a Claude Tag bundle's credentials, domains or targets means a GET on `/v1/organizations/claude_tag/bundles/{bundle_id}/credentials`, `/domains` or `/targets`. The Anthropic Go SDK wraps the results in `*pagination.PageCursor`, holding `anthropic.BetaClaudeTagBundleCredential` for credentials, `anthropic.BetaClaudeTagBundleDomain` for domains and `anthropic.BetaClaudeTagBundleTargetUnion` for targets. In all three cases the caller passes the bundle's ID to the beta `List` method of the corresponding resource.

```go
creds, err := client.Beta.Organization.ClaudeTag.Bundles.Credentials.List(ctx, bundleID, credParams)
domains, err := client.Beta.Organization.ClaudeTag.Bundles.Domains.List(ctx, bundleID, domainParams)
targets, err := client.Beta.Organization.ClaudeTag.Bundles.Targets.List(ctx, bundleID, targetParams)
```